Priya, a backend developer, keeps her team's code on Azure DevOps and a legacy service on AWS CodeCommit. Out of habit she copies the SSH address of each repository and hands it to Claude when she starts a Cowork task on her computer.

For both hosts, she should give Claude the `https://` URL instead of the SSH remote. Claude runs a Cowork task's shell commands, including `git`, in a virtual machine. Starting January 4, 2027, those commands might not connect to servers that support only finite field Diffie-Hellman key exchange or DSA keys, and using `https://` URLs in tasks is the fix for repositories on Azure DevOps or AWS CodeCommit.

Her network settings still decide which hosts the commands can reach. On her individual plan, they are in **Settings > Capabilities**, so Priya confirms there that both hosts are allowed.